After creating a Claude Managed Agents session from the shell, you give the agent a task by sending it a user message. The message is written as an event of type `user.message` whose `content` holds a block of type `text`. Copy the session's `id` from the output of `ant beta:sessions create`, then pass the ID and the event to the `ant` CLI command `ant beta:sessions:events send`:

```bash
ant beta:sessions:events send \
  --session-id <session_id> \
  --event '{type: user.message, content: [{type: text, text: "Summarize the benefits of type safety in one sentence."}]}'
```